**Worked example: a technical explanation from Claude that arrives as bullets and LaTeX**

A developer uses one of Claude's latest models through the Claude API to write long explanations of physics topics for a plain-text display. The drafts come back as short bullet points with raw `\frac{}{}` sequences. Four prompt edits address this.

The first edit changes the prompt's own style. It had been written as Markdown headings and bullets, and since a prompt's formatting might influence the reply, the developer rewrites it as paragraphs. Taking Markdown out of the prompt can lower the amount Claude produces.

The second edit names a container for the prose with an XML format indicator: "Write the prose sections of your response in <smoothly_flowing_prose_paragraphs> tags."

For tighter control, the third edit adds detailed guidance, shown here in shortened form:

````text
<avoid_excessive_markdown_and_bullet_points>
When writing reports, documents, technical explanations, analyses, or any long-form
content, write in clear, flowing prose using complete paragraphs and sentences. Use
standard paragraph breaks for organization and reserve markdown primarily for `inline
code`, code blocks (```...```), and simple headings (## and ###). Avoid using **bold**
and *italics*.

DO NOT use ordered lists (1. ...) or unordered lists (*) unless: a) you're presenting
truly discrete items where a list format is the best option, or b) the user explicitly
requests a list or ranking
</avoid_excessive_markdown_and_bullet_points>
````

Equations need their own instruction, the fourth edit. LaTeX markup is the default for math and technical explanations on Claude's latest models, so the developer asks for plain text only, rules out LaTeX, MathJax and notation such as `\( \)`, `$` or `\frac{}{}`, and specifies "/" for division, "*" for multiplication and "^" for exponents. Kinetic energy should then read (1/2) * m * v^2.